Two architects argue during a port. One wants cleaner class names and modern constructors, and the other wants everything named as before. Both ask whether the nicer design should win.

In run1-toml, the port of toml 0.10.2's `encoder.py` to TypeScript in Anthropic's code-migration-kit-with-claude-code, the difference report sided with keeping names. Translation A followed the rulebook and preserved the API surface, while Translation B, a scratch baseline, renamed and dropped classes. The ruling was "rulebook right" for that migration's purpose, because grep-parity and scenario reuse depend on the surface staying the same.

The report conceded that B's surface was better greenfield TypeScript design. It said this was the kind of improvement that S0 of the rulebook explicitly forbids, since S0 maps one class to one class. S4 adds that names stay exact and bans renames beyond case convention.